Priya switches between six terminal tabs all day and keeps losing track of which folder and model each Claude Code session is using. A custom status line fixes this: it is a bar at the bottom of Claude Code that runs her shell script and displays what the script prints.

The script receives session data as one JSON object on stdin. Its top-level keys include `cwd`, `session_id`, `session_name`, `prompt_id`, `transcript_path`, `model`, `workspace`, `version`, `output_style`, `cost`, `context_window`, `exceeds_200k_tokens`, `prompt_cache`, `fast_mode`, `effort`, `thinking`, `rate_limits`, `vim`, `agent`, `pr` and `worktree`. Several of these can be absent, so she shouldn't assume each one is there.

```bash
jq -r '"\(.model.display_name) \(.cwd)"'
```

She saves that in `~/.claude/statusline.sh` and registers it in `~/.claude/settings.json`:

```json
{
  "statusLine": {
    "type": "command",
    "command": "~/.claude/statusline.sh"
  }
}
```